`recommended_bid_refs` is a required list of strings on the selection record in Anthropic's claude-for-manufacturing plugin, the record of which supplier bid a buyer chose. It holds what the `supplier-quote-request` skill recommended, so that a decision against the recommendation stays visible. The list is empty when the skill made no recommendation. Beside it sits `follows_recommendation`, a boolean that is also required. Sample values from the supplier-bid contract:

```yaml
recommended_bid_refs: [SRC-2026-10-14-PN-4471-B-BO/VEND-5120/1]
follows_recommendation: true
```